"What's the limiting principle? Where does this rule stop?" is an application question, grouped with hypotheticals that alter a fact and with comparisons to an earlier syllabus case. Probing the court's grounds, the arguments it turned down and the position of a dissent, if there was one, falls under reasoning. Asking which policy is protected, whether the rule is sensible and what other approaches are available falls under policy. A law student meets these categories in `/law-student:cold-call-prep`, published in Anthropic's anthropics/claude-for-legal repository on GitHub.